Re-running a failed launch step should not leave a second copy of an agent behind. To prevent that, each step checks a record of ids before creating anything and skips whatever is already there. Ids go into that record immediately after the Claude Managed Agents API returns them, and the command `set -a; source IDS.env; set +a` exports them so that scripts and Python parsers started from the shell receive them too. The record is the file `IDS.env`, and the practice is an instruction to Claude in Anthropic's launch-your-agent skill.